**Per-message effort and fallback to Claude Opus 4.8 or Claude Sonnet 5**

*We use per-message effort, so there's an effort message in our conversation. How should my own retry after a refusal handle it?*

Neither Claude Opus 4.8 nor Claude Sonnet 5 has per-message effort, so the answer turns on whether you send a credit token to redeem fallback credit.

- **No token:** leave the message out of the retry on either model.
- **Token, retrying on Claude Opus 4.8:** keep the message in.
- **Token, retrying on Claude Sonnet 5:** drop the message, and drop the token along with it.

If a retry comes back with a 400 error for that message, apply the last rule and resend with neither the message nor the token.